The `instructions` field of a Claude Managed Agents dream has a limit: directives aimed at specific lines, like "change sentence X to Y", generally produce no change. A dream (research preview on the Claude API) synthesizes a new memory store from its inputs and does not act as an editor on the store's text. Precise fixes to a single memory are made by calling the Memory Stores API directly on the dream's output store.